# Choosing a client registration method for MCP authorization

SEP-991, a Model Context Protocol (MCP) proposal created 2025-07-07, left implementers with three ways to register an OAuth client. The proposal is Final and historical, so confirm requirements against the current specification.

| Method | How it works | Characteristic noted in SEP-991 |
| - | - | - |
| Pre-registration | A developer or user registers the client manually | Requires coordination |
| Dynamic Client Registration (DCR) | The client sends metadata to a register endpoint | Server manages a registration database; IDs are ephemeral |
| Client ID Metadata Document | The `client_id` is an HTTPS URL pointing to JSON metadata | Identifier is stable and auditable |

**Do the client and server already have a relationship?** Pre-registration remains the optimal choice in that case.

**Have they never met?** Client ID Metadata Documents were designed for this situation. The client publishes its metadata, the server reads it, and neither has to contact the other in advance. The HTTPS URL identifies the client and also anchors trust in it.

**Does the server operator want to set the trust policy?** With metadata documents, each server picks its own criteria, and clients do not have to change to accommodate them.

**Must a server pick only one?** No. Servers MAY support any combination. The metadata document joined pre-registration and DCR as a third option, and neither of those was altered.

**How does a client find out what is available?** It looks in the server's OAuth metadata for this setting:

```
client_id_metadata_document_supported: true
```

If the server does not offer the mechanism, DCR and pre-registration are the fallbacks a client can use.